A licensing manager at a power-tool company assumes that her American patent analysis will serve equally well for sales abroad. The fto-triage skill, the freedom-to-operate triage in the ip-legal plugin of Anthropic's claude-for-legal repository, warns otherwise. The US claim chart, built on the all-elements rule, the doctrine of equivalents, prosecution history estoppel and §284/§289 damages, does not transfer to other patent systems. The skill lists these differences:

- **Germany** has utility models (Gebrauchsmuster), the Schneidmesser/Kunststoffrohrteil questions for equivalents, and bifurcated proceedings that separate validity from infringement.
- **China** has utility models (shiyong xinxing), examination by its patent office, CNIPA, and different claim construction.
- **Japan** has utility models, examination by its patent office, the JPO, and a narrower doctrine of equivalents.
- **Europe** has unified patent court (UPC) procedure as of 2023.

Infringement and validity calls in those places need jurisdiction-specific review.